A chess coaching app shows Claude's thinking beside each move lookup. In one session on `claude-opus-5-6`, the thinking panel went empty partway through the reply, yet the request came closer to its output limit than the visible text suggested.

If the app's tools use `strict: true`, the Claude API flag that makes inputs follow a JSON Schema, a mismatched call is worth suspecting. A strict call mismatches when its input doesn't fit the schema or when it names a client tool the request didn't include, and such a call can change the rest of the request. Thinking that the response doesn't return can still count toward the output token limit, and the response might include no more thinking blocks. The app's panel should therefore tolerate missing thinking, and the developer shouldn't estimate token use from the returned text alone.